Claude Code's OpenTelemetry resource attributes describe the program and machine behind exported metrics and events. `service.name` and `service.version` identify the service. `os.type` names the operating system (for example `linux`, `darwin` or `windows`), and `os.version` holds its version string. `host.arch` gives the host architecture, such as `amd64` or `arm64`. `wsl.version` appears only on Windows Subsystem for Linux. `host.name` and `host.id`, the machine's name and ID, are off by default. The meter name is `com.anthropic.claude_code`.